When a due diligence checklist has to fit a target company's sector, the type of deal, and its complexity, the Private Equity plugin for Claude has a skill that both produces the checklist and tracks it. Request lists and status tracking are part of it, and its coverage spans all major workstreams. That skill is named `dd-checklist`.